**Beginner here: can Claude's computer use tool move sideways through a wide window, or only up and down? And is it dependable?**

Sideways works. The scroll action in the computer use tool takes a direction, which can be up, down, left or right, along with an amount that sets how far to scroll. Computer use is a client-side tool, so your application carries out the scroll in the environment you control.

Dependability varies by application. In some applications, scrolling doesn't take effect. A keyboard alternative such as Page Down can help there, so when a window stays put after a scroll, have Claude press that key instead.